The `/mcp` command in Claude Code opens the list of configured Model Context Protocol (MCP) servers, and it is where you sign in again to a server protected by OAuth. Type the command at the Claude Code prompt, select the server, and start the sign-in from that server's menu.

```text
/mcp
```

Use this when the server has rejected your stored token and appears in the list as needing authentication.